**What do I get for each Microsoft Purview label in the Compliance API, and which parts can be absent?**

Every entry in the `labels` array of a "found" `purview_sensitivity_labels` value has `label_id`, the label's ID in Microsoft Purview as a lowercase GUID. These fields are optional and can be null or absent:

- `entra_tenant_id` is the directory ID of the Microsoft Entra tenant that the label belongs to, a lowercase GUID. It is unset when the file does not name exactly one tenant, or names something that is not a GUID.
- `has_protection` tells whether the file says that the label encrypts it, and is unset when the file doesn't say.
- `set_at` is when the file says the label was applied, in UTC and whole seconds, and is unset when no readable time is given.